**Limits of the `"$ref": "#"` test schema**

The self-referencing schema below is accepted by the Claude API even though structured outputs don't support recursive schemas. Use it only to test `schema_enforcement_failed`, the schema mismatch stop reason on models later than Claude 5.5.

```json
{"type": "object", "properties": {"next": {"$ref": "#"}}, "required": ["next"], "additionalProperties": false}
```

With or without streaming, `content` holds only thinking or is empty. The test therefore doesn't cover JSON that is cut short, nor strict tool calls. You're billed for the request like any other.